Reviewing business rules in the Code Modernization plugin can be done in two ways. Without the live progress pane, `/code-modernization:modernize-review` asks in pop-ups. With the early-access pane there is a deck of rule cards, which by default holds the P0 rules carrying a defect, an SME note or a confidence below High (the `flagged` selection; `p0` and `all` are the alternatives). A filter narrows the deck by id, domain, title or cited file. That deck is opened by a different command, `/modernize-review-pane [flagged|p0|all] [filter]`.